During planning at a telehealth scheduling startup, the lead asks which of three annoyances justify writing automation. Nobody can tell who changed Claude's Slack add-ons last month, the support team waits days for new ones, and a stale one keeps appearing.

All three match what the Claude Tag API's Bundle plugins endpoints are for. A Claude Tag Bundle gives Claude tools in the Slack channels and workspaces where it's attached, and it loads plugins into Claude's sessions. With the endpoints, the team can:

- keep the list of plugins that Claude should load in Slack under version control
- hand a plugin to a team from a pipeline
- make a plugin stop loading in Slack

Uploading a plugin or editing its contents is a separate job for the Plugins API. The Claude Tag API is in beta and requires a Claude Enterprise organization.